**We know our code truncates history, yet the preserved-thinking replay came back spotless. How?**

Look at the test data before the code. The Claude API's preserved-thinking check (Claude Fable 5.1, Claude Haiku 5.5 and the other models that have it) verifies thinking blocks that a request sends back. If your slice of captured conversations never replays a thinking block, nothing can fail, and the perfect score says nothing about your harness. Read the replayed-thinking count first on every run, not just the suspicious ones. `drop_block_probe.py`, the replay script, warns when a conversation's maximum replayed-thinking count is zero. Such a conversation proves nothing, so it needs a capture whose requests do replay thinking.